No HIPAA eligibility and, outside self-hosted Managed Agents under Legacy ZDR, no zero data retention: that pair of statuses attaches to a short list of Claude Platform endpoints. Polling an outcome's result with `GET /v1/sessions/{session_id}` is one example of a request under `/v1/sessions`, which is on the list. The other two entries are `/v1/agents` and `/v1/environments`. An outcome here is the Claude Managed Agents (beta) feature in which an agent iterates until its deliverable meets a rubric.